**Key methods of `IZoomVideoSDK`**

`IZoomVideoSDK`, the singleton at the top of the Zoom Video SDK for Linux, has several methods that the Zoom plugin's video-sdk skill lists as key. `addListener()` and `removeListener()` register event callbacks. `isInSession()` checks whether the client is currently in a session. `getSessionInfo()` gives access to the session object, and the family of `get*Helper()` methods gives access to the feature helpers.

```cpp
IZoomVideoSDKSession* session = video_sdk_obj->getSessionInfo();
IZoomVideoSDKAudioHelper* audio = video_sdk_obj->getAudioHelper();
```